Some coding work relies on tools installed on your computer, your own configuration, or your machine's network. For that, keep Claude Code on your machine, where all three are available. A Claude Code cloud session is the weaker choice here, since it works from the repository alone and leaves local config out. Start a local session instead. If you also want to talk to it from claude.ai or the Claude mobile app, use a local session with Remote Control.